`continuousAccessEvaluation`, `sensitivityLabels`, and `toolPolicy` are optional fields in the local Microsoft 365 connector's `managedMcpServers` entry in Claude Desktop on 3P. `continuousAccessEvaluation` is `enabled` by default or can be `disabled`, and it governs how long the connector's Microsoft Graph tokens live and how fast they can be revoked. It needs Claude Desktop 1.49585.0 or later; earlier versions ignore it. `sensitivityLabels` names the Microsoft Purview sensitivity labels that the connector blocks. `toolPolicy` sets per-tool approval locks, as it does for any managed server.

```json
"continuousAccessEvaluation": "disabled"
```